**`Claude Code native binary at <path> exists but failed to launch`**

This message comes from the TypeScript Claude Agent SDK and has two meanings: the Claude Code binary at that path can't run, or the directory set in the `cwd` option doesn't exist. The SDK appends a suggestion about libc to the message. Treat that suggestion as one possible cause and not as a diagnosis, because a missing `cwd` directory or a file without execute permission can lead to the same text.